Not every prompt in an Enterprise Frontier Safeguards (beta) application should be followed right away when the applicant is a government agency. One request calls for a conversation first, either with the agency's account team or with Anthropic support, and the agency holds off until it has asked one of them. The request in question is a business check, which the Verification Portal, Anthropic's site for program applications, may present.